**Q: I just got a WACC out of my first DCF and have no feel for whether it's sensible. What does the dcf-model skill consider typical?**

A: That depends on the kind of company. The dcf-model skill, part of the model-builder plugin in Anthropic's financial-services repository, lists three typical ranges for the weighted average cost of capital (WACC), the rate used to discount cash flows in a discounted cash flow (DCF) model. Large-cap, stable companies typically fall at 7-9%. Growth companies typically land at 9-12%. High-growth or high-risk companies typically run 12-15%. The bands meet at 9% and 12%, and the rate climbs as growth or risk increases.